**Which Google Cloud provider offers Opus 5.5 fast mode in Claude Code**

A developer on Google Cloud who wants Claude Code's faster, higher-priced fast mode with Opus 5.5, a later Opus model or Fable 5.2 needs at least Claude Code v2.1.352. With Opus 5.6 the release must be v2.1.354 or newer. The work also has to happen somewhere other than Claude Desktop's Code tab, where the feature is unavailable. These conditions belong to the provider named Claude Models on Google Cloud (Anthropic managed).